Out of habit, every timed agent job at a secondhand-furniture marketplace opens with a chat-style request. One job must deliver a weekly price dataset. Another just browses new listings and comments loosely on trends. The lead developer suspects the two deserve different openings.

They do. In Claude Managed Agents, a scheduled deployment (beta, header `managed-agents-2026-04-01`) starts each run from its `initial_events`, and the default matches the one for sessions. A run whose job is one deliverable, such as a weekly report, a compliance scan's findings file or a dataset, starts with `user.define_outcome` plus a drafted starter rubric, giving a grader an artifact to score. A run that is conversational or has no checkable output starts with `user.message`.

The price dataset therefore gets `user.define_outcome` and a rubric, while the trend commentary keeps `user.message`.